A customer and an agent in a Zoom collaborative browsing session are told apart by a number inside their JSON Web Token (JWT). Customers are marked with 1, and agents are marked with 2. A token server built on the Zoom plugin's example passes that number as the third argument:

```javascript
function generateCobrowseToken(userId, userName, roleType)
```

The function writes it into the payload field that the Zoom Cobrowse SDK guide calls `role_type`.